Local transcripts kept under `~/.claude/projects` can be turned into a usage report for Claude Code sessions. A plugin on the claude.com marketplace takes those transcripts as its input and generates an explorable HTML report from them. The plugin that works from this directory is called Session Report.